Do you already know what the interface should look like, or should your user decide? If you know, spell the design out as a concrete alternative, because explicit specs get followed precisely. If the choice belongs to the user, ask for proposed options ahead of any building, which puts control in the user's hands. Either route reliably breaks the persistent default house style of Claude Opus 4.8, the warm cream, serif and terracotta/amber look that it otherwise brings to web UIs and slide decks.